Mark Greatrex, president of Cox Communications, named finding new sources of profitable growth as one of the toughest challenges when Anthropic asked, in a Q&A published June 25, 2026, what he was most excited to build next. He said it "would be huge" if Cox could restart growth in its core business, whether that meant residential broadband, wireless and video, or commercial services.